# Troubleshooting: streams and traces changed after an Anthropic C# SDK upgrade

These entries apply to .NET apps that moved to an October 2026 release of the Anthropic C# SDK.

**`Aggregate()` or `CollectAsync` does not return at `message_stop`.** This is intended. Version 12.56.0 (2026-10-14) changed both methods to return when the response body ends. Review any test or timing measurement that treats the `message_stop` event as the moment the call completes.

**The stream contains event names that the app has never handled.** Streaming responses arrive as server-sent events, each with a name. In version 12.59.0 (2026-10-20), the client began yielding events whose names it does not recognize. Give your event-handling code a branch for names it does not know.

**No SDK spans appear in the tracing backend.** Native OpenTelemetry tracing arrived in version 12.56.0, so check the installed version first. Then confirm that the tracer provider has the `com.anthropic.sdk.csharp*` source added, because that registration is how the app receives the SDK's spans. Finally, look for either of the two off switches: a client initialized with `OpenTelemetry = false`, or the environment variable below.

```sh
ANTHROPIC_OPEN_TELEMETRY=false
```

**You want the SDK's tracing turned off.** Use either switch. The client setting is made in code, and the environment variable is set where the app runs.

**Problems began when the major version moved from 12 to 13.** Version 13.0.0 (2026-10-21) added support for API version 2026-10-21, and that change was marked as breaking. A jump from a release older than 12.56.0 to 13.0.0 brings in the new API version and both streaming changes at once, so test each one separately.